A bookkeeper who looks after a landscaping company wants Claude to help collect late payments, but first she wants to read what is known to go wrong when several billing systems are involved. That list exists. The invoice-chase skill belongs to Anthropic's small-business plugin, kept in the GitHub repository anthropics/knowledge-work-plugins, and its reference file `small-business/skills/invoice-chase/reference/gotchas.md` opens with the line "Known failure modes for invoice-chase." The entries cover chasing overdue invoices across QuickBooks, PayPal, Stripe and Airwallex, including payments that PayPal can't see, test accounts in receivables, duplicate invoices, rate limits and voided invoices.

She can install the plugin in Cowork from claude.com/plugins, or in Claude Code with these commands:

```bash
claude plugin marketplace add anthropics/knowledge-work-plugins
claude plugin install small-business@knowledge-work-plugins
```